An OTEL (OpenTelemetry) endpoint exports Claude Cowork session data to an organization's SIEM (security information and event management system) or observability platform. The telemetry that it provides for Claude Cowork sessions is real-time and event-level. Administrators set up the endpoint during the deployment and launch stage of an enterprise rollout, and an organization running parent-child should test it in a sandbox first.